When tracing where a language value gets picked up in a React Native Android app built on the Zoom Meeting SDK, the point to look at is `updateMeetingSetting`. During that step the native bridge consumes the setting named `language`. The partner-built Zoom plugin in the anthropics/knowledge-work-plugins GitHub repository records this in the Android setup notes of its React Native Meeting SDK skill, among details it observed.